`GITHUB_TOKEN` permissions and Actions secrets need a check before you list Dependabot for Claude's PR Steward, because a workflow's access depends on what triggers it. When Dependabot triggers a run, or someone re-runs that run, GitHub gives it, for most events, a `GITHUB_TOKEN` that's read-only by default and Dependabot secrets in place of Actions secrets. When PR Steward's push or one of its labels triggers the run, it receives the same `GITHUB_TOKEN` permissions and Actions secrets as a run that a teammate triggers.